Last week Kwame asked two colleagues to supply secrets for Claude, one for Jira and one for a ticketing tool Claude has never been connected to. He kept notes in a spreadsheet and now can't tell who has responded.

Claude Tag lists unused setup links (links that let a teammate submit a credential for Claude) in its admin settings, under **Organization settings > Claude Tag > Claude's access**. The location depends on whether the service is already connected.

Jira already has a connector page, so its link appears there as a row in the **Access from** table reading **Setup link waiting for a teammate**. Once the link lapses, the row reads **Setup link expired**. No connector covers the new ticketing tool yet, so its link is listed on the **Claude's connectors** tab under **Setup links waiting for a teammate**.